An enterprise architect at an insurance firm has inherited four old platforms: a claims portal on .NET Framework, a billing system written in COBOL on a mainframe, a set of VMware virtual machines, and a SQL Server database. He wants to know whether one tool covers all of them and where each would end up.

AWS Transform, a plugin in the Claude plugin marketplace, handles exactly these four platform migrations:

- .NET Framework moves to .NET 8/10.
- Mainframe COBOL is transformed to Java.
- VMware virtual machines (VMs) move to EC2.
- SQL Server moves to Aurora.

So his portal would target .NET 8 or .NET 10, billing would become Java, the VMs would run on EC2, and the database would go to Aurora. He begins each one by asking Claude, for example with "move VMware to EC2".